Check which terms your company accepted before following the steps for giving Claude customers Enterprise Frontier Safeguards (EFS), which is in beta. If the answer is zero data retention (ZDR) only, with no acceptance of the EFS terms, those steps aren't the ones for you. The right place to go in that case is the guide called User profiles. A user profile is an API record that lets Anthropic tell one customer's or application's requests apart from other traffic.